"Reused context is cheap, so why summarize at all?" That was the reasoning behind a construction-site daily-log helper that lets its conversation on Claude Haiku 5.5 grow unchecked with prompt caching on.

Compaction at a token threshold on the Messages API, which summarizes history once the prompt reaches a trigger, came out cheaper even with caching. Anthropic compared four settings on October 21, 2026, in 45-request cached sessions on Claude Haiku 5.5. No compaction cost the most, $0.729 USD per session. The default 150,000-token trigger cost $0.272 USD, a 90,000 trigger $0.082 USD, and the lowest allowed trigger, 50,000, cost $0.075 USD. One caution applies before the developer budgets from these figures: the conversation was filler text with one-word replies, so summaries ran only 184 to 640 output tokens. The helper's own logs should be measured after compaction is enabled.